**Finding what a user typed to a Zoom Team Chat bot**

To learn what someone said through a slash command or a direct message, the Zoom plugin's sample Team Chat bot (anthropics/knowledge-work-plugins) looks at the payload field `cmd`. Three more fields come with it. `userName` is used in the log line, while `toJid` and `accountId` are passed to the send helpers when the bot replies.

```javascript
const { toJid, cmd, accountId, userName } = payload;

await sendTextMessage(toJid, accountId, 'Pong! 🏓');
```

The webhook event that delivers this payload is `bot_notification`, which `handleWebhook` routes to `handleBotNotification`.